**The idea-generation skill**

The idea-generation skill belongs to the market-researcher agent plugin in Anthropic's GitHub repository anthropics/financial-services, where it lives at `plugins/agent-plugins/market-researcher/skills/idea-generation/SKILL.md`. Its job is systematic stock screening and investment idea sourcing. Three methods are combined in it: quantitative screens, thematic research and pattern recognition. Together they surface new ideas on both sides of a trade, long ideas (bets that a stock will rise) and short ideas (bets that it will fall).